Imagine Claude Fable 5.1 asks for two files in one response and only one of them exists. The Python client still answers both requests in a single user message to the Claude API. It goes through `response.content`, and for each `tool_use` block it creates `{"type": "tool_result", "tool_use_id": block.id, "content": ...}`. The file that exists supplies its text as `content`. The missing one gets an error message such as `f"File not found: {path}"` as `content`, together with `"is_error": True`.